**Decision guide: which signal shows that Claude's earlier reasoning was lost?**

Preserved thinking on the Claude API (Claude Fable 5.2, Claude Haiku 5.5 and others) binds each `thinking` block to the system prompt, tools and messages before it. Editing that history invalidates later blocks. Several signals can reveal such a break, and they serve different purposes.

**To detect breaks, diff your own requests.** Comparing consecutive request bodies, as the helper script `prefix_diff.py` does, uses only what your application sent. It therefore works regardless of the form of the response. The three API surfaces below confirm and explain what the diff finds, listed from most to least reliable.

**To confirm a drop, read `input_transformations`.** This top-level response field is the contract. It requires the beta header `thinking-binding-controls-2026-08-01`; without that header you get no field and no notice of drops.

**For a hint about the edit, look for the `anthropic-thinking-prefix-mismatch` response header.** Some responses that report a drop, or return a 400 in `error` mode, carry it. Its `pattern` field suggests the shape of the edit, in the same vocabulary as `prefix_diff.py`, and `changed_validated` gives the first changed path. The header is unpublished and may change or disappear without notice, so nothing should depend on it. A missing header means only that no diagnosis was given: streamed responses can miss it, and a partner cloud's proxy may not forward it.

**If your code never sees headers, use the 400 text.** With `thinking.block_binding.prefix_mismatch_behavior` set to `"error"`, the error message states the diagnosis and usually ends by naming the first changed path. That closing sentence varies and is sometimes absent. The rejection comes before any output.